**Which JSON-RPC error fits a failed MCP completion request**

If a client asks a Model Context Protocol (MCP) server for completions with an invalid prompt name, or leaves out required arguments, the server SHOULD reply with Invalid params, code `-32602`. A server that does not support the completion capability SHOULD report method not found, which is `-32601`. For an internal error, the recommended code is `-32603`. All three are standard JSON-RPC errors applied to the `completion/complete` method.